**My pod posts to Entra's `/oauth2/v2.0/token` endpoint, so the token I hand to Anthropic must be v2.0, right?**

Don't infer the version from the URL. For Workload Identity Federation with the Claude API, look at the audience app registration, the one in your Microsoft Entra tenant that represents the Claude API audience. When it sets `api.requestedAccessTokenVersion: 2`, Entra issues v2.0 tokens. When `requestedAccessTokenVersion` is left unset, which can be the case with an existing registration you reuse, Entra issues v1.0 tokens instead.

To find out which you have, decode a sample token and read its `ver` claim. A value of `1.0` means the issuer URL, the wizard's **Token issuer** choice, the federation rule's `audience` and the client ID claim all take their v1.0 forms.